**Validating the MIME type of an MCP icon**

MIME type information for an icon in the Model Context Protocol (MCP) is advisory only. Under the 2026-07-28 specification, consumers must validate MIME types and file contents before rendering, detecting the content type via magic bytes, meaning the identifying bytes in the file itself. An icon is rejected on a mismatch or an unknown type, and consumers maintain a strict allowlist of image types.